**Matching major versions before a Kubernetes upgrade**

If the database server behind your Kubernetes deployment of self-hosted Claude Managed Agents runs major version 16, the dump tool on your upgrade machine should be major version 16 as well. The rule is an equal major version (16 or later), since a difference can make a restore fail. Test the connection ahead of the upgrade, using the password that a default install stores in the `cma-server-db` Secret. The tool in question is `pg_dump`.